Before setting up a place for her newsroom's agent to keep notes, an editor asks whether the title she picks is only cosmetic or whether it affects where the agent finds its files.

It affects the location. As documented for the `anthropic_beta_memory_store` data source in the Anthropic Terraform provider, the `name` of a memory store is a human-readable string of 1–255 characters, and the store's mount-path slug under `/mnt/memory/` is derived from it. A memory store is a named container for agent memories. When it is attached to a session via `resources[]`, it is mounted as a directory that the agent can read and write.

The editor's title therefore has two uses: people read it, and it determines the slug in the mount path under `/mnt/memory/`. The data source returns `name` as a read-only attribute.